The Tahoe Lead Removal Project turned to Claude to process Bell Systems technical papers from the 1920s while researching the lead cables in Lake Tahoe. Claude extracted information about cable design, choice of materials and original environmental considerations. Project organizer Evan Dreyer said the papers were incredibly dense and written in language that isn't intuitive to modern readers, describing them as "extremely long and complex documents where I was essentially looking for a needle in a haystack."